**Q: What did Claude Code 2.1.92 change about seeing costs, caching and release info?**

Three things changed in that area. For subscription users, the `/cost` command gained a per-model breakdown and a cache-hit breakdown. The `/release-notes` command became an interactive version picker. And Pro users got a new footer hint: when they return to a session after the prompt cache has expired, the footer shows roughly how many tokens the next turn will send uncached. Note who gets what in Claude Code 2.1.92: the `/cost` breakdown was added for subscription users, while the expired-cache footer hint was added for Pro users.